# Selection criteria: why Audience Strategies chose Claude for its research

Audience Strategies evaluated multiple AI models for producing the annual "State of Electronic Music" report on the UK's electronic music sector, and it chose Claude. Anthropic's case study of this Claude Enterprise customer names three deciding factors. Each corresponds to a question about the team's work.

**Could the model take whole transcripts?** The first factor was an extensive context window, meaning the amount of material that can be given to the model at once. The team was able to process entire interview transcripts without artificial constraints. Founder David Boyle said, "We can input vastly more information—more interview transcripts, strategy documents, and research pieces."

**Could a distributed team share the same materials?** The second factor was Claude Projects, which are shareable and hold knowledge files live-linked to the latest version of Google Docs. Audience Strategies has five people split between the UK and Australia, and they use these projects as shared knowledge bases. Because all materials link live from Google Docs, the case study says, version control issues disappear and everyone works from one dataset.

**Did the prose suit a published report?** The third factor was a natural writing style. To the team, the output felt human rather than artificially structured.

Boyle's overall judgment was that Claude "feels smarter in ways that matter to our work—researching, thinking, making decisions, and understanding the world." He added: "With Claude, I rarely need to explain anything. It just works."